Lena's policy-analysis agent works through stacks of reports. She worries that exact figures from the early reports will vanish once the long conversation is boiled down to a recap.

Compaction in the Claude API summarizes the conversation and may lose obscure specifics. Pairing it with the memory tool helps, because notes written to external storage under `/memories` live outside the context window. The Claude Cookbook's run with clearing, compaction and memory all active (March 20, 2026) shows the sequence. The research agent began by viewing `/memories`. After its first batch of four file reads, it created `/memories/batch1_notes.md`. Right after compaction, at turn 6, it viewed that file again, bringing about 2,370 tokens of its saved notes back into context.

That run passed `betas=["context-management-2025-06-27", "compact-2026-01-12"]` and set `"exclude_tools": ["memory"]` on the `clear_tool_uses_20250919` edit. Lena should remember that memory is only as good as what the agent chose to save.